**Q: Ways to split text for RAG? Using Claude on Vertex AI.**

There are three primary approaches to text chunking, the step in a RAG (Retrieval Augmented Generation) pipeline where documents are broken into retrievable pieces:

- **Size-based chunking** divides text into strings of equal length.
- **Structure-based chunking** splits on the document's structure, such as headers, paragraphs or sections.
- **Semantic-based chunking** groups related sentences or sections using NLP (natural language processing) techniques.

Each one has its own advantages and trade-offs. Size-based is the most straightforward, structure-based depends on documents having clear structural markers, and semantic-based is the most sophisticated but is computationally expensive.